**No temporary off switch for a member's own plugin**

An administrator who wants to stop a plugin that a member owns has no reversible option in the Claude Enterprise Plugins API. Installation settings cover organization-owned plugins, and a member's shares are read-only. If the plugin's marketplace is not `manual`, the API offers no way to withhold it at all. If the marketplace is `manual`, the single available action is irreversible deletion through `DELETE /v1/organizations/plugins/{plugin_id}`.